Two kinds of thinking are named in the Claude API error that Claude Mythos Preview gives for disabled thinking. One needs no configuration: with `thinking` unspecified, the model defaults to adaptive mode. The other has to be requested, and it is called extended thinking. The error, a 400 `invalid_request_error` triggered by sending the `"disabled"` type to this always-thinking model, tells developers who want extended thinking to use `"thinking.type.enabled"` together with `"budget_tokens"`.